# How to fill a web form and attach a file with the Messages API browser toolset

Completing a form with the browser toolset in the Claude Messages API involves locating elements, setting their values and, where the form has a file field, uploading files.

**1. Locate the fields.** The `find` action takes a plain-language `query` and answers with as many as 20 matching elements, each with an element reference. A `tab_id` is optional.

```json
{ "query": "file upload field" }
```

**2. Keep the references current.** A reference from `find` or `read_page` is used through a `BrowserRefTarget`. It belongs only to the tab that produced it, and it goes stale once the tab navigates or the page undergoes a major re-render.

**3. Set ordinary fields.** The `form_input` action, whose input type is `BrowserFormInputInput`, sets the value of an input, textarea, select or checkbox. Checkboxes take a boolean. Selects take an option's value or its text.

**4. Attach files.** The `file_upload` action sets a file-input element to one or more files. Its `target` has to be an element reference, and the input must include at least one of `paths` or `document_ids`.

- `paths` lists file paths on the browser executor's filesystem.
- `document_ids` lists references to files the harness has staged, which serves deployments where the browser executor cannot read the caller's filesystem.

Each of the two is an optional array of strings that holds at least 1 item when given. An input using `paths` looks like this:

```json
{
  "target": { "type": "ref", "ref": "ref_7" },
  "paths": ["/tmp/photo.png"]
}
```